Markdown waypoints are the human-readable protocol files that Steps 2, 3 and 4 of the clinical-trial-protocol-skill (anthropics/life-sciences) save, and users can edit them directly. Step 2 writes `02_protocol_foundation.md` with sections 1-6. Step 3 writes `03_protocol_intervention.md` with sections 7-8. Step 4 writes two files: `04_protocol_operations.md` with sections 9-12, and `02_protocol_draft.md`, the concatenated complete protocol. The individual section files are preserved for easier regeneration.